A declined application might not be visible to the platform when a customer applies directly to Anthropic for Enterprise Frontier Safeguards (EFS), so asking the customer about it is part of the process. Success is visible on Claude Platform. Scheduled calls to `GET /v1/user_profiles/{id}` retrieve the user profile, and three feature statuses turn `active` once Anthropic has approved the customer and the customer has accepted the EFS terms in the Verification Portal. Those features are `storage`, `cmek` and `human_review_exemption`.